**At home on my personal Claude account I use Auto all the time, but on my company's Team account I can't select it. Is something broken?**

Most likely nothing is broken. On Claude Team and Enterprise plans, an admin can turn off the Auto permission mode for the organization. When Auto is off, members can't choose it.

Auto is the mode in which Claude keeps working without stopping to ask about each step. The other mode, Manual, has Claude ask before using new tools or opening new sites. If you think Auto should be available to you at work, ask your admin whether it has been turned off. In admin settings the mode is named **Automatically approve**, so use that name when you ask.